**`ask_user()` inside a Python `confirm`**

`ask_user()` is a function you write to put a question to a person; the Claude SDK's beta computer toolset doesn't supply it. A `confirm` callable calls it for tools in your `ASK_FIRST` set, using the `BetaComputerConfirmContext` argument, whose `member` is the tool's name:

```python
from anthropic.tools.computer import BetaComputerConfirmContext

ASK_FIRST = {"type", "key", "hold_key"}

def confirm(context: BetaComputerConfirmContext) -> bool:
    if context.member not in ASK_FIRST:
        return True
    detail = shown(context.input.to_dict())
    return ask_user(f'Allow the "{context.member}" tool with this input?\n{detail}')

desktop = MyDesktop(display, confirm=confirm)
```

`shown` is your helper for presenting the input, and `MyDesktop` is your driver class. Unlisted tools pass without a question, including any added later.